**User hit cancel, we sent `user.interrupt`, and a workflow thread's custom tool call is still unanswered. Ignore it?**

Answer it. In the Claude Managed Agents beta, calls from the threads of a workflow run (a background multi-agent program execution) might still wait on your client after an interrupt, and each one needs a reply. To cancel an allowed custom tool call, return an error result that says why. In Python, where `event` is the `agent.custom_tool_use` event:

```python
client.beta.sessions.events.send(
    session_id,
    events=[
        {
            "type": "user.custom_tool_result",
            "custom_tool_use_id": event.id,
            "is_error": True,
            "content": [{"type": "text", "text": "Not run: the user cancelled the task."}],
        },
    ],
)
```

The flag is `isError` in Java and PHP and `IsError` in C# and Go. For a call that asks for confirmation, deny it: send `user.tool_confirmation` with `result` set to `"deny"`.